**One endpoint or central request logs for Claude Code**

Whichever API provider an organization selects for Claude Code, its network team still has to meet Claude Code's proxy and firewall requirements, since the choice of provider does not remove them. Two further network goals call for an additional component. Routing several providers through one endpoint, and logging requests in one central place, are both jobs for an LLM gateway.